**Q: My `--agents` error output in Claude Code ends with "…and N more". Where did the rest go?**

Claude Code caps that list. When an invalid `--agents` configuration produces more than 20 problem lines, it prints the first 20 under `Error: Invalid --agents configuration:` and replaces the remainder with `…and N more`. The value has more problems than the ones displayed.

Long lists can come from the schema check, which prints one line per problem when an agent definition doesn't match the schema for CLI-defined subagents. Fix the 20 problems you can see and run the command again to view what remains. With 20 problem lines or fewer, nothing is cut.